To see, across all of a law school clinic's cases, what is overdue and what is due within 3, 7 or 14 days, broken down by owner and practice area with unassigned items flagged, a user runs the legal-clinic plugin's `/deadlines` skill with `--report`, which is also its default. Changing an entry's fields, with a dated note logged, is `--update [id]`. The remaining flags are `--add`, `--complete [id]`, `--close [id]` and `--horizon=N`. This skill, from Anthropic's claude-for-legal repository, tells Claude to get confirmation before it commits any write.